**Carpenter's agent kept making wrong calls. Did he fix it with orchestration?**

No, although that was his first instinct. Michael Carpenter of Twilio reviewed his Claude Code sessions on the Feature Factory, his subagent development pipeline, and found a handful of friction events where the agent chose wrongly: misdiagnosing a failure, skipping a validation phase, using the wrong tools. He initially wanted more infrastructure, such as a queue runner, retry logic, or orchestration that would force the right sequence. The fix he reported was a 40-line markdown file. It named the specific tools to use, said "do not skip live call phases," and set per-phase retry budgets. In his account, every one of those events was solvable by encoding domain knowledge into the prompt.